**Denylist or allowlist for web tools**

One page can exist in several places: on the original site, in a web archive, in a cache, on a mirror, or on a related domain. A denylist stops only the listed hosts with their subdomains, so the copies stay reachable. Security for the web tools in Claude Managed Agents (beta) should therefore rest on naming trusted hosts in `allowed_domains`. The denylist that falls short for this purpose is `blocked_domains` (Java and PHP `blockedDomains`, C# and Go `BlockedDomains`).